**Scope and Containment in the `ncr-writeup` Skill**

Anthropic's Claude for Manufacturing plugin includes a skill named `ncr-writeup` for writing nonconformance reports (NCRs), the records a plant raises when parts fail to meet requirements. Its reference file, `scope-and-containment.md`, divides the response to a nonconformance into two steps with a fixed order. Scope comes first and establishes how many parts are suspect. Containment comes second and deals with those parts wherever they physically are. The order matters because the scope decides how many parts containment has to go and find.

Scoping starts from a distinction between parts found and parts suspect. According to the reference, the quantity somebody found is almost never the quantity that is suspect. If an inspector pulls three parts for a first-article recheck and two fail, the answer is not "2." The question is what else the same cause could have reached, and the starting position is stated this way: "if the cause could have affected the whole run, the whole run is suspect until proven otherwise."

Containment does not wait for an explanation. It happens before anyone knows the root cause, since its purpose is to stop the damage rather than to account for it. In the reference's words, "A containment plan that waits on a diagnosis is not containment."

To keep the plan complete, the skill addresses five locations in every NCR: `installed_at_customer`, `at_customer`, `in_transit`, `wip_at_machine` and `finished_goods`. They are listed by urgency, which is roughly the reverse of how easy each is to reach. A location appears even when its quantity is zero, because leaving it out would read as "no parts there" rather than "nobody has checked."